**Q: Does a regulated function in Claude Enterprise need a custom exception for every setting?**

Treat it as one posture handled through the ordinary system, not five separate exceptions. Payments & Trust at Pluto, Claude Academy's example company, shows the set:

- **Structure:** its own group.
- **Access:** the same surfaces as neighboring groups, with Claude Code held until visibility reporting is in place and connectors read-only.
- **Governance:** approve-first.
- **Spend:** a group cap sized like any other group's, with every increase request reviewed before approval.
- **Visibility:** the shorter retention window, set organization-wide, with the Compliance API on and a named reader in the security review.

The posture holds because it needs no special machinery, so review the five answers together as a set. If your whole organization is regulated, that set is your baseline.